A QA lead notices that developers on his team tend to check only the cases where users behave as expected. He wants a rule that stops a component from shipping with nothing but easy cases.

The Verifiable React sample in Anthropic's anthropics/cwc-workshops repository shows such a rule. Each unit (a registered component or feature) declares fixtures, which are named, reproducible render configurations. A fixture marked `probe: true` is an adversarial edge case. The sample's reasoning is that a unit with zero probe fixtures has only replayed the happy path. To enforce this, `matrix.test.ts`, the CI file that runs every unit × fixture and asserts verdicts, requires every unit to have at least one probe fixture. In the sample, a unit that tests only the happy path cannot ship.